`compact-2026-01-12` is the beta for server-side compaction on the Claude API, and it works with the SDK tool runner, the beta helper that automates the agentic loop. Along with the beta, the request carries a `compact_20260112` edit in `context_management`. The tool runner supports streaming as well, so neither feature forces a manual loop. Compacting at a moment you pick yourself is a different option that needs the beta `compact-2026-09-04` instead.